**Config checks before replacing a setup-created MCP tunnel CA (Claude Enterprise)**

*Our config has drifted since install. What must it look like before I replace the CA that tunnel setup generated?*

These conditions apply when you supplied no certificate and setup created the certificate authority (CA). Correct anything that differs.

On Helm, check `values.yaml`, or the Application if you use Argo CD:

* `tunnel.domain` has a value.
* `certificates` contains `setupTokenSecret` and nothing else, naming the `tunnel-setup` Secret.
* `setup.skip` is not `true`.

On Docker Compose, compare the `setup` service and `.env` with the reference deployment. They must match, with three allowed differences: your own values, any forward proxy lines, and any `COMPOSE_PROJECT_NAME` line.

Helm values that set `caSecret` or `serverCertSecret` call for a different procedure.